**Customer use, links and terms are one-way for the company**

**Customer use** is one of the two ways to classify an organization during Enterprise Frontier Safeguards (EFS, beta) setup on Claude Platform, the other being **Internal use**. Once selected, the company can't undo it by itself. Two other setup actions in the Verification Portal share that property: linking an organization to the company and accepting the EFS terms. The setup should therefore be planned before the prompts are opened, and the company should know what getting access changes for its linked organizations before it accepts.